# Debug logs, raw responses or middleware: observing traffic in the Anthropic TypeScript SDK

A developer who wants to see what passes between an application and the Claude API has several tools, and they serve different purposes.

**Debug logs are for a person investigating a problem.** A client created with `logLevel: "debug"` records HTTP requests and responses, including headers and most bodies. Some authentication-related headers, for example `x-api-key` and `authorization`, are redacted. Sensitive data in bodies might remain readable. The record is also incomplete, because these bodies are skipped: file uploads and downloads, error responses that get retried, and streamed responses other than an event the SDK fails to parse.

**Logs are the wrong input for a program.** They are intended for debugging only, and their format and content may differ between releases. A dashboard that needs a header value should read it from the response.

**`.withResponse()` is for code.** Called on the `APIPromise` that most methods return, it resolves to `data`, the parsed result, and `response`, the raw `fetch()` `Response`:

```typescript
const { data: message, response: raw } = await client.messages
  .create({
    max_tokens: 1024,
    messages: [{ role: "user", content: "Hello, Claude" }],
    model: "claude-opus-5-6"
  })
  .withResponse();
console.log(raw.headers.get("X-My-Header"));
console.log(message.content);
```

The body is normally read and parsed before the call returns. With `stream: true` or a file download it's left alone, and `data` is the unread stream or `Response`.

**SDK middleware covers the tool runner.** The beta helper `client.beta.messages.toolRunner()` doesn't return an `APIPromise`, which rules out `.asResponse()`, the method that returns a raw `Response` with its body unread. To see this helper's response headers, use SDK middleware.